A hotel chain's guest-messaging assistant reaches Claude through Amazon Bedrock. Its developer is writing a test script and has pasted in a grading snippet from a side project that talks to the first-party Anthropic API.

The snippet needs rewriting. All code in an eval runner, the script that runs the app on each test input, must use the same provider's client class and model-ID format as the app under test. Judge calls, where a model grades an output, are included in that rule. Here both the app calls and the judge calls use the Amazon Bedrock client class and Bedrock's model-ID format.

A Claude app may call the first-party Anthropic API, Claude Platform on AWS, Amazon Bedrock, Vertex AI or Foundry, so the provider is something to read from the app's entry point before writing any runner code.